To decide when a manager should be consulted, an employee-onboarding tool keeps a hand-written list of tool names in its Go code. One day its Claude Managed Agents session stalls on a call that is not on the list.

The stream itself marks calls that need a decision. A tool call pauses in two situations: when it falls under `always_ask`, and when it falls under `auto` and no determination was reached. Either way, the streamed event has its `EvaluatedPermission` set to the ask value, so a single comparison in the Anthropic Go SDK (under `client.Beta`) catches both:

```go
current := stream.Current()
if current.EvaluatedPermission == anthropic.BetaManagedAgentsAgentEvaluatedPermissionAsk {
    // decide, then send an allow or deny confirmation
}
```

The answer goes back through `client.Beta.Sessions.Events.Send` as an `OfUserToolConfirmation` event. When nobody is attending the run, the decision should be to deny.